**`autoContinueAtUsageLimit`**

`autoContinueAtUsageLimit` is the Claude Code setting that lets a session wait for a usage limit to reset, and it must be on for a dynamic workflow run (a script orchestrating subagents) to pause at the limit. Turning it off during a wait ends the wait, and the waiting agents fail. In the Desktop Code tab, the **Auto-continue when limits reset** checkbox on a session-limit card must be checked too, as it is by default. Unchecking it stops runs in Code tab sessions from pausing, unless managed settings set `autoContinueAtUsageLimit` to `true`.